**How to compact at the end of a request you already sent**

Suppose an app on Claude Platform on AWS returns thinking blocks to a model with preserved thinking and wants keep-tail compaction, where older messages are summarized and newer ones follow the summary block unchanged. Thinking in the retained messages stays valid only under the conditions for kept thinking, and one condition concerns where you cut. Cutting at the end of an earlier request satisfies it.

1. Record the `messages` of a request you have made.
2. Compact exactly those messages.
3. Keep everything added to the history afterward, and place it behind the block.

In this Anthropic Python SDK fragment, `sent_count` is the number of messages the earlier request carried, `client` is your configured client, and `MODEL` holds your model ID.

```python
older, recent = history[:sent_count], history[sent_count:]
summary = client.beta.messages.create(
    model=MODEL,
    max_tokens=16000,
    system=SYSTEM,
    betas=["compact-2026-09-04"],
    messages=older,
    compaction={"type": "summarize"},
)
if summary.stop_reason == "compaction":
    history = [{"role": "assistant", "content": summary.content}, *recent]
```

A cut between an `assistant` reply and the next `user` message is the other placement that meets the same condition.

Check the model too. The feature is in beta on Claude Platform on AWS for Claude Haiku 5.5; Claude Sonnet 4.6, 5, 5.5 and 5.6; Claude Opus 4.6, 4.7, 4.8, 5, 5.5 and 5.6; and Claude Fable 5, 5.1 and 5.2. Claude Mythos models are not listed on this platform.